Joining a meeting through the Zoom Meeting SDK requires a JWT that has been signed with a secret credential, and this token is called the signature. The credential used to sign it is the SDK Secret, which comes from the Zoom Marketplace together with the SDK Key. The `build-zoom-meeting-sdk-app` skill in the partner-built Zoom plugin for Claude says to produce the signature on a server, because the SDK Secret must never appear in client code.